**Q: We call `POST /v1/messages` with our own HTTP client, and the Claude API's `anthropic.messages.create` span isn't attached to our trace. A teammate using the Anthropic SDK sees it nested properly. What's the difference?**

The `traceparent` header. The API's OpenTelemetry span takes as its parent the span named in the request's `traceparent` header, and without that header it has no parent. Send the header from your HTTP client to attach it.

For your teammate, the span in the header is the SDK's own `anthropic.messages.create` span, so the API span becomes its child. The SDK span in turn hangs under whichever span is current in the application when the method is called, and it has no parent if none is current.